An organization that wants Azure role-based access control (RBAC) and its own identity management to govern who can call Claude in Microsoft Foundry should authenticate with tokens. Each request carries an access token in the `Authorization: Bearer {TOKEN}` header, and the Foundry resource must have this method enabled before you obtain the token. The method is called Microsoft Entra ID authentication, and Entra ID is the service that issues the token.